A new connector belongs in Claude for Financial Advisors only when some skill actually reads from it, according to the repository's CONTRIBUTING.md. Once that condition is met, two files are involved. The description of the connector goes in README.md, and its declaration is made a single time, in the JSON file named `.mcp.json`.